**Surely there's some client-side trick that imitates the compaction and inline-tool betas on a platform that lacks them?**

Treat those history shapes as having no append-only form there. Under Claude's preserved thinking, replayed `thinking` blocks are checked against the conversation before them, and an append-only form is one that avoids editing that conversation. On-demand compaction (`compact-2026-09-04`) and inline tool definitions (`inline-tools-2026-09-15`) add such a form for shapes that have none without them. Where a beta is unavailable, the remaining approach is to measure and decide, and to freeze and replay. For compaction, availability depends on the model as well as the platform: Claude Fable 5.2, for example, is not listed for the form on Amazon Bedrock.